**We poll the Compliance API for transcripts. I thought Inference hooks were purely for blocking, but could they push transcripts to us?**

They can. Inference hooks send a Claude Enterprise organization's governed prompts to your AI security server, and that server can archive each transcript on arrival and always allow the request:

```json
{"action": "allow"}
```

That gives you real-time transcript archival, a push-based alternative to polling the Compliance API.

Two other uses are worth knowing. Prompt telemetry measures how your organization uses Claude at the moment of use. Policy engines apply your own rules before inference starts, for example model allowlists, project-scoped restrictions, or working-hours controls.